**A report made of a summary table and linked case rows**

Some hill-climb reports show a summary table, then one row per eval case with the primary metric for each round and links out to each trace file. A developer running the claude-api skill's `/claude-api hillclimb` loop can follow such a link to read the conversation behind a score that dropped. This layout is the product of the lite builder, `shared/evals/report/build-report-lite.mjs`, which runs when the full viewer is absent from disk.